Updating Claude Desktop for macOS sometimes demands both administrator access and write permissions, and those permissions have to cover the enclosing folder, `Claude.app`, and every contained file. A user who is missing them cannot update the app. These requirements apply when Claude Desktop was installed in the system folder, `/Applications`, rather than in the user's own `~/Applications` folder.